To create a Claude Managed Agents session and set the agent working in a single request, include the opening events in the creation call. `POST /v1/sessions` accepts as many as 50 of them, drawn from `user.message` and `user.define_outcome`, in the `initial_events` parameter. Any list with at least one event launches the agent loop, so a follow-up send-events request is not required to get started.